# Self-Test: Caching, Speed and Availability in the Message Batches API

These practice questions cover Claude's Message Batches API, which runs many Messages API requests asynchronously as one Message Batch.

**1. Ten thousand batched requests share a long style guide. A colleague adds a first request with `max_tokens: 0` to pre-warm the prompt cache. What happens?**

The API returns a validation error. Batched requests must set `max_tokens` to `1` or higher. Pre-warming, which writes a cache entry ahead of the real request, is unsupported here because an ephemeral entry written during batch processing would likely be gone before the follow-up request runs.

**2. What should the colleague consider instead?**

Prompt caching with the 1-hour cache duration. Processing a batch can last more than 5 minutes, so the longer duration can raise the cache hit rate when requests have context in common.

**3. Can `speed` shorten the wait for a batch?**

No. The parameter controls Fast mode, which tunes the latency of synchronous calls and doesn't apply to asynchronous batch work. Including it causes a validation error.

**4. Can a dashboard show tokens arriving by setting `stream: true` on batched requests?**

No, that setting is rejected with a validation error as well. Batch output arrives as a single file.

**5. The job uses `claude-haiku-5-5` today and may move to `claude-opus-5-6`. Is batching still possible?**

Yes. Every active Claude model supports the Message Batches API.

**6. On which platforms is the feature stable?**

The Claude API, Claude Platform on AWS, and Claude Models on Google Cloud (Anthropic managed).